**Matching a credential source to a credential kind in Claude Desktop 3P**

When a tool on the device produces the provider credential, the Enterprise Admin Console keeps only a path to a script, which executes as the user's operating-system account. That credential kind is **Helper script**. When you deploy an AWS profile or a Google Cloud credentials file to every device, the matching choice is **Cloud vendor profile**. A setup such as Amazon Bedrock behind an authenticating proxy fits **Identity provider sign-in (OIDC)**. Which of these three you can select depends on the inference provider.